**Which artifacts outlast the cleanup**

Owen, an operations lead, relies on artifacts that Claude built in a Cowork project. His organization deploys Claude Desktop with its own model provider and has set a period after which old chats and tasks are deleted. He wants to know what survives.

Artifacts that Claude made in a task stay when the task is deleted. A chat's artifacts stay if Owen used them within that period. They also stay up to 30 days longer in these cases: while a scheduled task's run is overdue or still going, or after the last run of a scheduled task that is on failed or started without one of its folders. That extension doesn't apply to a task in a paused project.